# Design note: incremental chat sync with the Compliance API

**Goal.** Keep a stored copy of a Claude Enterprise organization's claude.ai chats current by running List chats (`GET /v1/compliance/apps/chats`) repeatedly, organization-wide and with `order_by=updated_at`.

**State between runs.** The job stores a cursor, the value that marks its position in the list. Results are sorted ascending by the `order_by` field, with ties resolved by `id`, and each response includes `first_id`, `last_id`, and `has_more`. The job persists the final page's `last_id` and submits it as `after_id` when it next starts. Since the cursor is opaque and bound to its sort key, the job never parses it and never reuses it under `order_by=created_at`, where it would draw a 400 error. Any time bound in the query is an `updated_at.*` bound, to match the sort.

**Repeated chats.** An older chat shows up again ahead of the saved cursor in three situations: it receives a new message, it moves into or out of a project, or it is deleted in claude.ai. Each run therefore mixes brand-new chats with changed ones. Processing is idempotent and keyed by chat `id`, so handling the same chat twice produces no duplicate record.

**Known gap.** Other edits are not guaranteed to bring a chat back. A rename is one example, so a stored `name` can be out of date.

**Deletions.** When a user deletes a chat in claude.ai, it remains listed with `deleted_at` set and `name` empty, and its messages come back without content. The job records such a chat as deleted and does not treat it as an update, because no content is left to fetch. Hard-deleted chats, removed through the Compliance API or after the retention window expires, cannot be retrieved at all.